**Q: My plan was to use the Batch API and the Files API in our HIPAA-ready Claude API org and just accept that those calls sit outside the BAA. Will that work?**

It won't, because those features are unavailable to you as well as uncovered. On a HIPAA-ready API organization, five features are not covered under Anthropic's Business Associate Agreement (BAA) and are not accessible to HIPAA-ready API users:

- Batch API
- Files API (beta)
- Skills API (beta)
- Code Execution
- Web Fetch

Design your integration without them. Web Fetch is easy to confuse with web search, which is a different feature. Web search in the Messages API is covered under versions of the BAA accepted after 4/1/26.